**Offboarding script deletes projects, then records their cost codes. Wrong order?**

*Step one removes a departing employee's claude.ai projects. Step two fetches each project's `cost_code` for our records. Step two fails every time.*

Yes, swap the steps. After a claude.ai project is deleted, the Admin API project tag endpoints (beta, for eligible Claude Enterprise organizations) answer requests for it with a `404` error, so its tags, the labels used for cost reporting, can't be read or changed through them. Fetch the tags first, for example with the Python SDK:

```python
project_tags = client.beta.organization.apps.projects.tags.retrieve(
    "claude_proj_01KGp4eZNug9ri4kE35RSppq"
)
```

Archiving behaves differently. An archived project's tags stay readable and settable like any other project's, so if your process archived projects in step one, archiving wouldn't block the lookup in step two.